**Q: Grant Guardian adoption numbers?**

Two figures appear in Anthropic's customer case study on the Patrick J. McGovern Foundation (PJMF), the philanthropy that built Grant Guardian with Claude to review nonprofit finances before grants are awarded. The first is volume: hundreds of grants had been processed since the tool launched. The second is reach: over 100 philanthropies across the United States were using Grant Guardian when the case study was written. Both are stated as approximate amounts, "hundreds" and "100+", and the second shows that the tool was in use well outside PJMF's own grant making.